**When generated code uses a button option that doesn't exist**

A front-end developer asks an AI assistant for a settings form. The result refers to a component name his company never used and passes it an option that isn't defined anywhere. He spends the afternoon correcting it and wonders how to stop the guessing.

Tseha, listed in the Claude marketplace, addresses this case. Component names, props (the inputs a UI component accepts) and design values differ between organizations. According to Tseha's listing, once Tseha is connected, Claude queries it for live, organization-specific information before writing any code. The listing contrasts this with guessing component names, props or design values from training data.

The order is the important part of the claim: the lookup comes first and the code comes second. The developer would connect Tseha and sign in. Its tools include `search_components` and `get_component`.